A tutoring app for secondary-school maths has a drawer labelled "See how the tutor reasoned". Its developer runs the tutor on Claude Managed Agents, wired the drawer to the events that arrive while the agent is thinking, and finds nothing in them to display.

That result is expected. The `agent.thinking` event in a Managed Agents session is a progress signal: it says that the agent is thinking, and it does not carry the thinking content. The text that the agent outputs arrives in a different event, `agent.message`.

The app should therefore use the two events for different jobs. When `agent.thinking` arrives, it shows an indicator such as "Working on it". When `agent.message` arrives, it renders the tutor's text. By default `agent.message` is buffered, meaning that it is emitted only after the model request that produced it finishes.